**Q: I'm onboarding a new hire tomorrow and have never done Google Cloud access before. What do I actually grant so she can use Claude Models on Google Cloud (Anthropic managed)?**

Grant her a role on the Google Cloud project. A role is a bundle of IAM permissions, and three predefined ones exist:

- `roles/claude.viewer`: the `get` and `list` permissions on workspace resources
- `roles/claude.user`: everything a viewer has, plus all other permissions on workspace resources
- `roles/claude.admin`: everything a user has, plus the permissions checked on your Anthropic organization

The place of the grant differs from the place of the check. You attach the role to the project, and its permissions are then checked on a workspace or on the Anthropic organization. If she'll be sending messages, `roles/claude.user` is the smallest of the three that allows it.